`triggerDataCollect` is the TRES Finance mutation that the tres-recon-gaps skill, part of the TRES Finance plugin for Claude Code, tells Claude to run once the user says they have finished adding plugs. If needed, Claude is to find an equivalent by introspecting with `get_schema_summary`. The data collect makes TRES sync the latest on-chain balances so that the reconciliation gaps update.

```graphql
mutation TriggerDataCollect {
  triggerDataCollect {
    success
    message
  }
}
```